**Q: curl one-liner for deleting a skill with my Anthropic API key?**

Set `SKILL_ID` to the skill's identifier and `ANTHROPIC_API_KEY` to your key, then call the Claude API's beta Delete Skill endpoint:

```bash
curl https://api.anthropic.com/v1/skills/$SKILL_ID \
    -X DELETE \
    -H 'anthropic-version: 2026-10-21' \
    -H "Authorization: Bearer $ANTHROPIC_API_KEY"
```

The `-X DELETE` flag sets the HTTP method, and the skill ID forms the last segment of the URL. The key travels as a bearer token in the `Authorization` header, while `anthropic-version` is set to `2026-10-21`. This command is for `api.anthropic.com`. Claude Platform on AWS, Google Cloud (Anthropic managed) and Microsoft Foundry use other hosts and credentials.